**Q: What staffing problem did LaunchNotes see that made a product like Graph worth building?**

Jake Brereton, COO at LaunchNotes, pointed to the squeeze on middle managers. In Anthropic's case study he said: "The macroeconomic environment has forced companies to tighten their belts, which has particularly impacted middle management in product engineering." He put numbers on it: "Many engineering managers who previously oversaw teams of five now manage fifteen, yet still need to deliver the same quality of leadership and results." Graph, LaunchNotes' developer productivity product built on Claude in Amazon Bedrock, is positioned to help engineering managers lead those larger teams.